An upgrade checklist tells the developer of a farmers' market vendor assistant to change a named option, and he has several YAML files open with no idea which one should receive it or how deeply to nest it.

Self-hosted Claude Managed Agents separates server settings from chart values. A server setting has one home per platform. On Kubernetes, it goes under `server.config` in the server values file, `cma-server-values.yaml`. On Docker Compose, it goes in `compose.config.yaml`.

Chart values exist for Kubernetes, and upgrade items that are marked Kubernetes name values of this kind. They go outside `server.config`. So the developer looks for that marking first and then picks the location. During an upgrade, he makes the edit in the new release's copy of the file unless the item says otherwise.